**Soft freeze date for the March 2027 MCP release**

The soft freeze date is the point at which the Core Maintainer review window closes for the Model Context Protocol (MCP) specification release targeted for March 30, 2027. It falls 2.5 months before the release. The date also binds Specification Enhancement Proposals (SEPs) that were already accepted. They keep their accepted status, but each must be Final and merged by the soft freeze to be included. The 2027-03-30 release page at https://voting.modelcontextprotocol.io/p/releases/2027-03-30 lists the exact milestone dates.